**Building an eval report when the full viewer is missing**

An installation of the claude-api skill may lack the full report viewer, and `/claude-api hillclimb` still needs an HTML report for each round of eval tuning. The rule is to look for `shared/evals/report/build-report.mjs` first and use it if present. When that file is not on disk, the job goes to `shared/evals/report/build-report-lite.mjs`. Nothing else about the invocation differs: the runtime is `node` or `bun`, the target is `.claude/hillclimb/<flow>/`, and the script paths resolve from the skill's base directory.